**Plugin configuration loading and plugin template usage**

Two patterns in the plugin-dev plugin's command-development skill, plugin configuration loading and plugin template usage, bring a plugin's own files into a Claude Code slash command. Both combine the `@` file-reference syntax with `${CLAUDE_PLUGIN_ROOT}`, the environment variable that supplies a portable path to the plugin. The first loads a plugin configuration file:

```markdown
@${CLAUDE_PLUGIN_ROOT}/config/config-name.json
```

The second supplies a plugin template to use for generation:

```markdown
@${CLAUDE_PLUGIN_ROOT}/templates/template-name.md
```